**Q: If my server works in the MCP Inspector, it's been tested under the same protocol Claude Code speaks, correct?**

Not necessarily. MCP has versions, each named by a date, and the two tools don't always use the same one. Recent releases of Claude Code ask each MCP server for the 2026-07-28 version and use it if the server supports it. The MCP Inspector defaults to the version before that, 2025-11-25. A default Inspector session may therefore connect differently from Claude Code. To match recent Claude Code releases, test again with `--protocol-era modern`, since "modern" is the Inspector's name for 2026-07-28.